A startup's product lead likes how quick and cheap a smaller model is for most of her agent's work, but she worries about the moments when it settles on a weak plan. Running everything on the most capable model feels like paying for expertise she needs only occasionally.

The advisor strategy on the Claude Platform targets that gap. In this arrangement, faster, affordable models call more intelligent models to evaluate plans or work, with the aim of improving performance. The quicker model stays in charge of the task, and the stronger model acts as the advisor it consults to check a plan or review what was produced. The advisor strategy is listed as a beta feature, which she should factor in before relying on it.